**Q: I'm a new IP paralegal and haven't run this yet. What will the output of `/ip-legal:invention-intake` look like?**

You get an invention screen memo. This skill, in the ip-legal plugin of Anthropic's claude-for-legal repository, opens the memo with a bottom line of PURSUE, INVESTIGATE or DECLINE and one plain-language sentence giving the reason. A table follows with six screens: novelty signals, obviousness flags, § 101 eligibility (US subject-matter eligibility), public disclosure / bar dates, detectability, and strategic value. Each row has a ✓ / 🟡 / 🔴 verdict and one-line reasoning. After the table come open questions, meaning things that would change the answer, and finally a decision tree of next steps. The memo is a first-pass screen and not a patentability opinion.